**The `claude_chat_tags_updated` activity only gives me `tkey_` IDs. How do I see the tag name?**

That is all the activity contains. In the Claude Enterprise Compliance API's Activity Feed, `claude_chat_tags_updated` lists the IDs of the tag keys that changed on a chat, each with the prefix `tkey_`. It never includes a key's text, such as `cost_code`, or a tag's value.

To turn an ID into text, get the tag key by its ID. That lookup takes an Enterprise Admin API key with the `read:project_tags` scope. For values, List chats and Get chat messages return a `tags` object mapping each key to its current value, and those two endpoints use a Compliance Access Key.